A subagent went from running to idle and sent its report, but which files did it open along the way? In Claude Managed Agents (beta), the session-level stream (the primary thread) may not answer that. It gives the coordinator's trace in combination with a shortened view of subagents, made of status transitions and messages between threads. To debug individual tool calls, take the subagent's thread ID and list its events with `GET /v1/sessions/{sid}/threads/{tid}/events`, or follow them as a stream with `GET /v1/sessions/{sid}/threads/{tid}/stream`.